An organization that already manages permissions in AWS IAM and buys software through AWS Marketplace may want its Claude usage handled the same way, without giving up Anthropic as the operator. That combination exists: SigV4 signatures authenticate the requests, IAM governs who can make them, and the Marketplace carries the billing, while Anthropic keeps running the Claude Developer Platform behind it all. The name of this offering is Claude Platform on AWS, and it is separate from the partner-operated Amazon Bedrock.